**Helping Claude Code understand your codebase and standards**

For Claude Code to understand how a company's code is organized and which coding standards apply, the company should put effort into written documentation. That guidance can live at more than one level: individual repositories can carry their own, and the organization can deploy a version that applies everywhere. In each of these places, the file that carries the guidance is named CLAUDE.md.